**Q: What happens when one of Claude for Manufacturing's multi-step chains reaches a gate?**

It stops at that approval point and says which gate and which step it stopped at, in the chain's own numbering. The plugin's `approval-gates.md` gives this sample: "Paused at Gate 1, step 4. The questions are drafted for you to send. Nothing downstream runs until the customer answers." If you ask where sign-off is needed, the answer must list every gate with its step, never a bare count like "there are four gates." Work that depends on the far side of a gate is not drafted ahead. No customer quote is written while its questions are still open, and no hour is derived from a model before the estimator has confirmed it.